Without a duty to disclose AI use, a company cannot tell which portions of its deliverables have unsettled copyright status. In consulting, development, content creation or design work, where AI-assisted creation is foreseeable, an agreement lacking AI disclosure, a representation about AI's role, and a way to separate AI-assisted from human-authored portions is rated 🟠 High. The advice is to add an AI-use representation and a disclosure obligation, under this tag:

`[review — copyright status of AI-generated works is an evolving area; verify against current Copyright Office guidance and case law]`

The rule comes from the `ip-clause-review` skill in Anthropic's claude-for-legal `ip-legal` plugin.